To keep log files small, an engineer testing a Claude API agent that reconciles spreadsheets for a bakery chain stores only each case's final reply and score. Debugging now means guessing at what happened in between.

The single highest-leverage habit for a debuggable eval is saving the full trajectory, meaning the complete record of one attempt. A trajectory is kept per (case, rep), where a rep is one repeated trial of a case, so three reps of a case leave three records. Each record holds:

- every message
- every tool call and its result
- every error
- the grader's own inputs and outputs

The last item covers the scoring step as well as the agent. With all four on disk, he can trace an odd score to a fact about the model or to a bug in the eval.